**Snapshotting, cloning and exporting BigQuery tables**

Snapshots, restores, clones and plain copies of BigQuery tables share one job type. The `operationType` field selects `SNAPSHOT`, `RESTORE`, `CLONE` or `COPY`, alongside `destinationTable`, `writeDisposition` and either `sourceTable` or `sourceTables[]`. That job type is `copy`. Moving a table out to GCS is different: it uses `sourceTable`, `destinationFormat`, a `compression` of `NONE` or `GZIP`, and `destinationUris`, where a URI like `gs://bucket/prefix-*.csv` shards the output because it contains `*`. The bigquery-api skill in Anthropic's claude-tag-plugins repository names this export job type `extract`.